**When cache diagnostics compares nothing**

Suppose an application on the Claude API leaves the `diagnostics` object off one request and includes it on the next, pointing `previous_message_id` at the earlier response. The server then has nothing to compare against. The same typically happens if the earlier request belonged to a different workspace or has aged out. Cache diagnostics, where the platform provides it, reports this situation as `previous_message_not_found`. A second result, `unavailable`, likewise signals that the two requests were never compared, and it should not be read as the location of a prompt-cache miss.